**Q: We want to cut spending on Claude Sonnet 5. What are the effort options, and how much do we give up one step down?**

One step down from the default is `medium`, a cost-saving level comparable to Claude Sonnet 4.6 at high effort. Effort controls how many tokens the model spends, and Claude Sonnet 5 defaults to `high` on both the Claude API and Claude Code. The other levels serve these purposes:

* `high` suits complex reasoning, coding and agentic tasks where quality outranks speed or cost.
* `xhigh` is meant for the hardest coding and agentic tasks.
* `low` fits high-volume or latency-sensitive workloads, such as chat and non-coding uses that prioritize fast turnaround.
* `max` delivers the absolute highest capability, with no constraints on token spending.

In the Messages API, set the level with `output_config.effort`.